**Building Claude assistants that do related tasks in sequence**

An assistant that carries out several connected tasks one after another depends on messages being passed along, tool results being formatted, and the conversation continuing from step to step. In Claude Academy's Vertex AI course, these three jobs run automatically after the initial Python setup, so such assistants are easy to build on Claude. That setup is the basic tool-use infrastructure, also called the framework, and it must be built first.